**Worked example: reading the multipliers in Claude's model pricing**

Anthropic's pricing page for Claude expresses two options as multiples of the ordinary price and attaches a time condition to a third set of prices. This example uses a hypothetical round number, not an actual rate: a workload whose input and output tokens cost $100 at standard pricing.

**Option 1: US-only inference.** Anthropic offers this for workloads that need to run in the US, at 1.1x pricing for input and output tokens.

$100 × 1.1 = $110

The hypothetical workload costs $10 more.

**Option 2: fast mode.** Fast mode is offered for Opus 5.5 and Fable 5.2 at 2x standard pricing.

$100 × 2 = $200

In exchange, Anthropic states that speeds are up to 2.5x faster. The 2.5x figure is an upper bound, so an estimate should treat the 2x price as stated and the speedup as a maximum. The two calculations above consider each option alone.

**A condition to record: prompt caching.** If the workload uses prompt caching, the estimate should note which cache duration the price assumes. The caching prices listed on the pricing page reflect a TTL, or time to live, of 5 minutes. Anthropic describes extended prompt caching separately, and an estimate that relies on it should consult that description.